**Headless mode in Claude Code**

Headless mode, now called non-interactive mode in Claude Code's docs, is built around the `-p` flag, short for `--print`. It runs Claude Code as a one-shot command with no interactive UI. Because it reads standard in and writes standard out, it pipes like any other shell tool:

```bash
claude -p "summarize the changes in this diff"
```

Pick headless mode over a cloud scheduled task, which runs on Anthropic's infrastructure, when the job needs your own environment or logic wrapped around the run.